**Five timeouts in a row and the export is still running**

An export on another system has hung. The application answered it with `status: "running"`, and each pause runs out with no news, after which `claude-opus-5-6` may simply ask to pause once more. The cycle can repeat because a time limit bounds a single `wait` call and leaves the async call open. Abandoning the export is the application's job on the Claude Messages API: it ends that call early. Any one of those waits that lasts beyond the lifetime of the prompt cache also costs the cache.